Claude's role in trade pre-clearance, as Anthropic's guide "The AI investment firm" describes it, is to relay decisions and not to make them. An employee asks Claude, "Can I trade this?" The firm's own pre-clearance system checks the restricted list and the holding-period rules and reaches the decision. Claude passes the outcome back to the employee and logs the exchange.